**Q: If Claude Fable 5.1 runs the SDK computer toolset on a platform, Claude Fable 5.2 must as well, right?**

That holds everywhere but Amazon Bedrock, which lists Claude Fable 5.1 and Claude Fable 5 for the browser and computer use SDK toolsets and leaves out Claude Fable 5.2. All three versions are listed on the Claude API, Claude Platform on AWS, both Claude Models on Google Cloud offerings and Microsoft Foundry (hosted on Anthropic). Microsoft Foundry (hosted on Azure) lists none of them.

So Claude Fable 5.1 and Claude Fable 5 are missing from one platform, Azure-hosted Foundry, while Claude Fable 5.2 is missing from two. The toolsets ship in the Python and TypeScript SDKs and are in beta through the Messages API.